**Q: I sent a schema with `client.messages.create()` in Python. Where does Claude's JSON end up, and how do I get a dict out of it?**

With structured outputs, which make Claude's response follow your JSON schema, the JSON arrives in the response's text content block. Pick the block whose `type` is `"text"`, then decode its string with `json.loads`:

```python
import json
import anthropic

client = anthropic.Anthropic()

response = client.messages.create(
    model="claude-opus-5-6",
    max_tokens=1024,
    messages=[{"role": "user", "content": "Extract the name: John Smith wants a demo."}],
    output_config={
        "format": {
            "type": "json_schema",
            "schema": {
                "type": "object",
                "properties": {"name": {"type": "string"}},
                "required": ["name"],
                "additionalProperties": False,
            },
        }
    },
)
text = next(block.text for block in response.content if block.type == "text")
contact = json.loads(text)
```

After the last line, `contact` is an ordinary Python dict that you can index, as in `contact["name"]`.